The build-connector skill in Anthropic's Small Business plugin tells Claude to build only what was scoped, whichever build path is used, and contrasts two scopes:

```
Bad:  Connect ServiceTrade.
Good: Pull open work orders daily, with customer, description, and assignee,
      so they appear in the morning brief.
```

The skill calls the second "buildable this afternoon and testable against a known answer," and the first a project with no definition of done. Further endpoints can be added when something needs them.